`join_url` is one of the values typically returned when a meeting is created through the Zoom REST API. The REST API skill of the Zoom plugin for Claude, a partner-built plugin in Anthropic's knowledge-work-plugins repository, says it is for participants, who use it to join through Zoom clients or web join links. It is separate from `start_url`, which the skill describes as the link for the host.